**Complex, autonomous work (smart report section)**

"Complex, autonomous work" is a section in every smart report, the Claude Enterprise feature that analyzes how a team uses Claude. It shows the sessions that score highest on four measures: task complexity, time saved, how long Claude worked on its own, and the expertise required. Like the rest of a smart report, it helps with understanding adoption and should not be used to evaluate individual performance or make employment decisions.